**Vetting a mod before it loads in Claude Code**

An organization's policy mod can examine another mod (a code-running plugin) at the moment it is about to load and turn it away. The information it gets is the same list that `claude plugin validate` prints. Refusing is open to a mod placed in the `prependPlugins` setting, which runs ahead of users' mods. Claude Code delivers the list once for every such load, through an event called `plugin.register`.